`thinking: {"type": "adaptive"}`, sent in a Claude Messages API request to a model that thinks by default, is the same as leaving the `thinking` field out. The equivalence holds for behavior and for caching. Models that think by default include Claude Opus 5.6, Claude Sonnet 5 and Claude Haiku 5.5. It doesn't hold on a model such as Claude Opus 4.8, where an absent field means that thinking is off.